**Questions and answers: how Claude Code treats content from elsewhere (2.1.224 to 2.1.228)**

*Can a skill synced from claude.ai take the place of one of my local commands?*
Not since Claude Code 2.1.228. That release hardened synced skills so that they no longer shadow local commands or MCP prompts. Their descriptions are sanitized and labeled, and on your machine the body of such a skill neither runs `!` commands nor expands `@` files.

*Does `claude agents` ask before working in an unfamiliar directory?*
Yes. Version 2.1.225 gave it a workspace trust prompt for untrusted directories, the same behavior that `claude` has.

*How can I fix exactly which plugin archive gets installed?*
The `archive` plugin source, added in 2.1.224, installs a plugin from a zip file over HTTPS and needs neither git nor npm. It supports SHA-256 pinning, which is optional.

*Will a message from another Claude Code session always arrive without my involvement?*
That depends on the receiving session. Sessions can message each other through the `SendMessage` tool, and 2.1.224 added the settings `crossSessionInbound` and `dialogExpiry` for this traffic. A session running with bypassed permissions has incoming cross-session messages held for your approval. Any other session receives them automatically.

*What happens to a photo that I attach from the Claude app?*
Through Remote Control, from 2.1.225 onward, the photo is shown to Claude directly. Previously it was read from disk with a separate tool call.